Pluto is the fictional company in Claude Academy's Claude Enterprise deployment course. Its example rollout objective is for all five business units (Retail, B2B, Payments & Trust, Platform, and Ops) to use Claude in daily work by the end of the quarter, measured as weekly active usage in each unit, without a single security escalation from Payments & Trust, which operates under financial regulation. If a choice would speed adoption but risks that escalation, Pluto takes the slower path, because the constraint must hold.